**Q: My Claude Code plugin's hook never runs at all. I suspect that I forgot to make the file executable. Could that be it?**

It could. A missing executable permission is one of three things that the plugin-dev hook-development scripts README says to check when a hook doesn't execute:

- **Shebang:** the script needs its interpreter line, `#!/bin/bash`.
- **Permissions:** the script must be executable, which `chmod +x` sets.
- **Path:** the script's path in `hooks.json` must be correct, and the README says to use `${CLAUDE_PLUGIN_ROOT}` there.

If `chmod +x` doesn't fix it, move on to the other two. The plugin-dev toolkit's `hook-linter.sh` checks for shebang presence, and `validate-hook-schema.sh` detects hardcoded paths in `hooks.json`.